# Worked example: signing in to a Claude apps gateway and tracing a request

Suppose a developer runs Claude Code 2.1.295 on a laptop that has no managed settings, and the team uses a Claude apps gateway, which passes model requests to upstreams such as Amazon Bedrock or the Anthropic API.

**Signing in.** The developer sets `forceLoginMethod: "gateway"` and `forceLoginGatewayUrl` in their own user settings. Version 2.1.295 added support for both keys in that location on machines with no managed settings, and with them in place `/login` opens on that gateway.

**Noticing a second model.** Later the administrator sees Haiku 4.5 traffic from a session that runs on another model. This is expected, because 2.1.295 made background requests behind a gateway use Haiku 4.5. On a gateway that does not serve Haiku 4.5, the session's model handles them as a fallback.

**Controlling the destination.** To decide which models reach which upstream, the administrator adds the optional `models` list that 2.1.295 gave every upstream. Models missing from the list are never sent to that upstream, even on failover, and an entry can use one `*` as a wildcard.

**Opening a support case.** One response needs investigation. The administrator takes its `request_id` from Claude Code telemetry and finds the same value in the gateway's audit log. The two match because the gateway, as of 2.1.295, sends a `request-id` header on successful inference responses. The matching `inference` audit event carries `upstream_request_id`, the ID from Amazon Bedrock, the Anthropic API or another upstream, which was added for support cases.